**Q: I've been telling my team that sandbox-runtime isolates Claude Code as thoroughly as a VM does. Is that accurate?**

Not at the kernel level. A process sandboxed with Anthropic's sandbox-runtime, the OS-level isolation tool for Claude Code and Agent SDK agents, uses the same kernel as the host, which is where it differs from a VM. In theory, a vulnerability in that kernel could let code break out of the sandbox. Some threat models can accept that risk. If yours calls for kernel-level isolation, run the agent under gVisor, which intercepts system calls in userspace before they reach the host kernel, or in a separate VM.